Speaker diarization, the task of telling who said what in a meeting, is the reason the Zoom plugin's Linux transcription bot guide (in anthropics/knowledge-work-plugins) gives for handling per-user audio alongside the mixed stream. Doing so is optional. The Meeting SDK delivers each user's audio together with a `uint32_t` value called `node_id`, which identifies that speaker. The callback that a bot overrides to receive it is `onOneWayAudioRawDataReceived`.

```cpp
void onOneWayAudioRawDataReceived(AudioRawData* data, uint32_t node_id) override
```